`web_fetch` and `web_search` are tools that run on Anthropic's side, so they do not pass through the sandbox or its policy in the anthropics/claude-quickstarts OpenShell demo for Claude Managed Agents. The demo's agent file, `agents/openshell-demo.md`, turns both off, which leaves the NVIDIA OpenShell sandbox as the agent's only route to the network. An MCP server added to the agent is another route, and `policy.yaml` does not cover it either.